Every Friday, the developer of a Claude-based tool that summarizes building-inspection notes pastes the same eight notes into the app and counts how many summaries look right. One week it's seven, the next it's six, and nothing in the code has changed. He can't tell whether a prompt edit would even register.

His test is too small. In an eval, meaning a set of inputs run through the app and graded, fewer than fifteen inputs lets a single flaky case swing the score. A flaky case is one that passes on some runs and fails on others. With eight notes, one such flip moves the pass rate by 12.5 points. The `/claude-api build-eval` workflow puts the lower end of a first eval at about fifteen inputs, with a range up to a hundred, so he should add notes until he is inside that range.